Owen is planning sprint tasks for an app in which Claude lists a user's repositories. He has written a ticket for his backend team to call GitHub's API whenever Claude asks for repository data, even though the app already connects to a GitHub tool program.

That program is an MCP server, the component in MCP that provides tools, and it makes the actual API call to the external service. After the MCP client, the bridge inside Owen's server, sends a CallToolRequest, the MCP server calls GitHub to fetch the user's repositories. GitHub returns the repository data, and the MCP server wraps it in a CallToolResult. The result travels back through the MCP client to Owen's server. His backend's part is to receive that data and use it in a follow-up request to Claude.